"Qualified" is the zero data retention (ZDR) eligibility of structured outputs, the Claude Platform feature that shapes Claude's response to a JSON schema. In practice, neither the developer's prompts nor Claude's outputs are stored. The JSON schema is the one item that is cached, and it stays cached for up to 24 hours counted from the last time it was used. Restrictions apply to Covered Models.